Anything is a software startup based in North America. Its product is an AI agent, powered by Claude and the Claude Agent SDK, that lets non-technical people turn ideas into working software products without writing code. The Claude Agent SDK is a collection of tools for building agents on top of Claude Code. Anthropic profiled the company in a customer case study titled "Anything builds coding agent for 1.5 million users with Claude Agent SDK," which reported 1.5 million users building on Anything's platform.